**What counts as "Internal use" when linking a cloud account to Anthropic? We just run a Claude assistant for our own staff.**

An assistant for your own staff fits. In the Verification Portal's question about what a linked AWS account or Google Cloud project is used for, **Internal use** covers assistants, coding help, or data analysis for you or your team. The other option, **Customer use**, is for a product or service that people outside your business use. If the same account also runs something for outside users, split the two uses into separate accounts. Choose carefully: some access levels work only with **Internal use**, and Anthropic support has to be involved if you want a different answer later.